A teacher at a school network built a lesson-planning add-on for Claude and has passed it along to various colleagues over the term. The network's technology coordinator wants to know who has been given it.

Because the Plugin is member-owned, the Claude API call to use is List Plugin Shares:

```
GET /v1/organizations/plugins/{plugin_id}/shares
```

It lists the shares that the Plugin's owner has given, with the most recently granted first. A share has one of three recipients: every member of the organization, an RBAC Group, or one member. From the results, the coordinator can tell whether the teacher opened the Plugin to the whole network, to a group such as a department, or to individual colleagues.